A 3D-printing marketplace uses an agent to repair customers' model files, and the agent leaves its intermediate work in each session's sandbox. The developer wants agents stopped automatically when a review calls for it, and assumes a stop works like a freeze that later thaws.

In self-hosted Claude Managed Agents, the matching setting is **Auto-pause**, part of risk detection, and its effect is larger than a freeze. When an agent is paused, three things happen: all of its running sessions stop, new sessions are blocked, and the sandboxes of all its sessions end. An administrator can click **Resume** on the agent's page, but resuming does not bring those sandboxes back.

The developer should weigh that loss for the repair agent before enabling the setting, which is done on the **Risk detection** page by clicking **More actions**, turning on **Auto-pause**, and confirming.